**Updating a credential without its secret**

Omitting the secret from a credential update produces an HTTP 400 beta error in the Claude API under either of two conditions. The first is that the update lets the credential match a request it did not previously match. The second is that the update changes a setting in `auth`. The error's `details` object is of type `BetaCredentialAuthRequiredErrorDetails`, and the Beta reference gives the code as `credential_auth_required`.

```
error_code: "credential_auth_required"
```